**`/contact_center/queues/batch` and `/contact_center/queue_templates`**

The path `/contact_center/queues/batch` is where the Zoom Contact Center API works on queues in bulk. POST there batch-creates queues with a template, and DELETE there batch-deletes queues. The templates have their own paths: one GET lists them, and another GET fetches a single template by `{queueTemplateId}`.

```
POST   /contact_center/queues/batch                       Batchcreatequeueswithatemplate
DELETE /contact_center/queues/batch                       Batchdeletequeues
GET    /contact_center/queue_templates                    Listqueuetemplates
GET    /contact_center/queue_templates/{queueTemplateId}  getQueueTemplate
```